**Viewing versus managing Zoom video playlists**

Two APIs let an app see Zoom video playlists, and five let it change them. Creating, updating and deleting playlists, plus adding or deleting playlist videos, fall under `video_mgmt_playlists:write` and `video_mgmt_playlists:write:admin`. The viewing pair, List playlists and List playlist videos, is mapped by the Zoom plugin's classic OAuth scopes reference in `anthropics/knowledge-work-plugins` to `video_mgmt_playlists:read` and `video_mgmt_playlists:read:admin`.